The Compliance API scopes of a Console Admin API key, the `sk-ant-admin01-...` credential made in the Claude Console, cover two areas at most:

- **Activity Feed**, when the key was created while the Compliance API was on for the organization.
- **Safety Cases and Safety Notices**, when the key was created while the Safety Cases API was available to the organization.

Any endpoint of Claude's Compliance API that requires a different scope, such as one that reads chats or files, answers this key with 403 Forbidden.